**What `run_workflow` hands back**

`run_workflow(model, raw_subtasks)` executes a fan-out for the orchestrating model (`claude-opus-5-6`) in Anthropic's Python orchestration mode example on Claude Platform. One `ThreadPoolExecutor` serves both phases: `pool.map` runs the subtasks, then runs a verification prompt for every result. The output is a single string in which each `[agent N: task]` result is followed by its `[verify N]` verdict, letting the orchestrator weigh the two side by side. Fan-out multiplies token usage, so keep it for work that justifies the cost.

```python
with concurrent.futures.ThreadPoolExecutor(max_workers=MAX_CONCURRENT) as pool:
    results = list(pool.map(run_one, subtasks))
    verify_prompts = [
        verify_prompt_for(task, result) for task, result in zip(subtasks, results)
    ]
    verdicts = list(pool.map(run_one, verify_prompts))
```